**Adding days and measuring gaps in different warehouses**

Moving a date seven days forward is `date_column + INTERVAL '7 days'` in PostgreSQL, `DATEADD(day, 7, date_column)` in Snowflake or Redshift, and `DATE_ADD(date_column, INTERVAL 7 DAY)` in BigQuery, where `DATE_SUB(date_column, INTERVAL 1 MONTH)` goes back a month. Measuring a gap also changes argument order, since BigQuery leads with the end value and closes with the unit:

```sql
DATEDIFF(day, start_date, end_date)     -- Snowflake, Redshift
DATE_DIFF(end_date, start_date, DAY)    -- BigQuery
TIMESTAMP_DIFF(end_ts, start_ts, HOUR)  -- BigQuery
```

These forms are listed in sql-queries, a skill of the Data Analyst plugin in Anthropic's knowledge-work-plugins repository.